A Zendesk custom agent is an AI agent, running on Claude, that a Zendesk customer creates for its own service work. Setup has two steps: the customer writes instructions in plain English, then connects the agent to Zendesk actions and to outside tools like Jira and Google Drive in a few clicks. According to Anthropic's Zendesk case study, it takes about 30 minutes to set up something that used to take months of engineering work.